An OAuth app in Claude Platform OAuth (beta) is a registration in your Claude organization, which is your company's organization account with Anthropic. Its job is to identify your product to `auth.claude.com`. The registration has a client ID, a name, a logo, a homepage, and redirect URIs. Your back end sends the client ID as the `client_id` parameter.